**Logging the outcome of a retried request**

An app that logs refusal handling on the Claude Messages API has two questions per response: did a second model run, and did it answer? The second is settled by `stop_reason`, where `refusal` means that no answer came. The first is settled by scanning `usage.iterations` for an entry whose type is `fallback_message`. With server-side fallback (beta), a response that has this entry and a `stop_reason` other than `refusal` was answered by the fallback model.